One application may call both a pre-4.7 Claude model and a newer one through Amazon Bedrock. Its API version upgrade then splits along the model line. Calls to the earlier model stay on whatever API version they use today. Calls to Claude 4.7 or a later model can move forward, because those are the Bedrock models for which Claude API version `2026-10-21` became available.